To answer whether a certain lens fits a certain camera body and is covered by the damage waiver, staff at a camera rental house check a compatibility list, the rental terms and an inventory note. Customers wait in chat for ten minutes while someone cross-references all three.

This is a need for quick information synthesis, one of the key indicators Anthropic lists for automating portions of customer support with an LLM (large language model) such as Claude. Human agents might need time to research or consult multiple sources. Claude can quickly retrieve, process and combine information from vast knowledge bases.

A developer building the rental chatbot on the Claude API should note one condition: to give product information, Claude must have the necessary information in its context. That might make a RAG (retrieval-augmented generation) integration necessary for the compatibility list, terms and notes.